**Q: Is Kubernetes the only identity source that works with programmatic access for MCP tunnels? We're a Google Cloud shop.**

Google Cloud works. Programmatic access for MCP tunnels (research preview on Claude Platform) relies on Workload Identity Federation, and the identity provider can be one such as a Kubernetes cluster, AWS IAM, Google Cloud, or GitHub Actions.

Whichever provider you use, turning on **Set up programmatic access** in the Claude Console requires three things:

1. A registered OIDC issuer for the identity provider that your tunnel stack presents tokens from.
2. A federation rule with the `workspace:manage_tunnels` scope.
3. That rule's service account added to the workspace the tunnel is in.

Your own role must also be allowed to manage federation rules, or the toggle isn't shown.